Halfway through fixing a mistyped address, the only developer at a small board-game publisher faces two sets of instructions and considers running both to be safe. The connection lets Claude Enterprise look up print-run quantities on an internal server.

Doing both is the wrong move. Deploying a corrected domain or ID on a Claude Enterprise MCP tunnel means following only the steps for the server certificate that the install uses. With your own server certificate, setup doesn't run: you check the certificate against the correct domain, renew it if needed, correct any added Docker Compose host, and apply the change. With a certificate issued by the setup component, you remove the stored domain and run setup.

Both paths lead to the same check: test the tunnel with a tool call. On a research preview tunnel, these instructions require release 3.0.0 or later.